Response-length statistics for an ed-tech company's Claude Code sessions look too low, because some turns count as zero characters. The developer traces them to messages with an empty `content` array from the Compliance API's local session messages endpoint (Claude Enterprise, sessions on users' machines). Their `provenance.type` is `content_unavailable`, and two values of `provenance.reason` explain them.

With `client_aborted`, the client closed the connection or canceled the request before the response completed, so the response was not captured. Partial output that had already streamed to the client is left out. Only assistant-role turns get this reason.

With `oversize`, a single message exceeded the per-message size bound. The message still appears in the transcript, but without its content.

Neither record represents a zero-length answer, so both should be excluded from the average and tallied separately by reason.